Before code tries to change or remove a credential in a Claude Tag Bundle, it can check whether the Claude Tag API (beta, Claude Enterprise organizations only) permits that. Certain credentials, including those whose type the API has no way to add, can't be updated or deleted through it. A boolean on the credential identifies them by being `true`. It is `ReadOnly` in the C# and Go SDKs, `readOnly` in the Java and PHP SDKs, and `read_only` in the API's JSON response.